Ravi automates report cleanup for an accounting office with a Python agent. He installed the new Anthropic package and changed the module name in his import, but he kept asking for `ClaudeCodeOptions`, the settings object where he picks the model and permission mode. The import no longer matches what the package calls it.

In the Python Claude Agent SDK, formerly the Claude Code SDK, the type `ClaudeCodeOptions` was renamed to `ClaudeAgentOptions` as a v0.1.0 breaking change. He updates both the import and the constructor call:

```python
# BEFORE (claude-code-sdk)
from claude_code_sdk import query, ClaudeCodeOptions

options = ClaudeCodeOptions(model="claude-opus-4-7", permission_mode="acceptEdits")

# AFTER (claude-agent-sdk)
from claude_agent_sdk import query, ClaudeAgentOptions

options = ClaudeAgentOptions(model="claude-opus-4-7", permission_mode="acceptEdits")
```

The `model` and `permission_mode` arguments in this example stay the same. Ravi searches his other scripts for the old type name and replaces each occurrence.